An ID string alone isn't enough to use an unlisted Claude model from Apple's Foundation Models framework. The Claude for Foundation Models Swift package (beta) must know which fields it may send, since one rejected field is a hard error, and it deliberately won't infer that. For a model that refuses sampling parameters and takes only `low` and `high` effort, you spell this out in an explicitly constructed `ClaudeModel` and supply it to `name:`.

```swift
ClaudeLanguageModel(
  name: ClaudeModel(
    id: "claude-experimental-x",
    capabilities: .init(samplingParams: false, effortLevels: [.low, .high])
  ),
  auth: auth
)
```